# Reading time and writing time in a Claude API call

Two clocks can run on a request to the Claude API. The first stops when the opening token of the response arrives, and its reading is called time to first token, or TTFT. The second stops when the whole task is finished. Prompt length acts very differently on each.

TTFT is sensitive to how much the model has to read. Each input token that is not served from the prompt cache lengthens it, and the delay is paid again on every call that carries that token. An unused paragraph in a prompt therefore slows the first call, the tenth call and all the calls in between. Images count as input as well: a picture sent at a higher resolution than the task requires is extra reading, and sizing it to the task is one way to trim. For a product where a person watches the screen until text begins to appear, less input means a shorter wait.

The whole-task clock is usually dominated by something else, which is the time spent writing output. Consider a job that turns a short brief into a long article and delivers it only when complete. Cutting that job's prompt mostly lowers the bill, and the finish time moves little.

Neither case comes with a number of seconds that can be promised beforehand. The saving varies with the model, the workload, the traffic load, the time of day and the network, so advance reasoning supplies only the direction of an effect. When general guidance recommends one thing and a specific method recommends another, an eval (a test of the change on the workload's own tasks) settles the question.